# One Thread Stream, Three Platforms: A Comparison

Stream Session Thread Events, a Managed Agents beta endpoint, can be called on the Claude API, on Claude Platform on AWS and on Google Cloud (Anthropic managed). All three curl requests end in `/v1/sessions/$SESSION_ID/threads/$THREAD_ID/stream` and send the same version and beta headers. They differ in host, credentials and the place where a workspace ID goes.

**Claude API.** The host is `api.anthropic.com`, and the API key travels as a bearer token. This request includes no workspace ID.

```bash
curl https://api.anthropic.com/v1/sessions/$SESSION_ID/threads/$THREAD_ID/stream \
    -H 'anthropic-version: 2026-10-21' \
    -H 'anthropic-beta: managed-agents-2026-04-01' \
    -H "Authorization: Bearer $ANTHROPIC_API_KEY"
```

**Claude Platform on AWS.** The host contains the region, the request is signed with AWS SigV4, and the workspace ID is a header.

```bash
curl https://aws-external-anthropic.$AWS_REGION.api.aws/v1/sessions/$SESSION_ID/threads/$THREAD_ID/stream \
    -H 'anthropic-version: 2026-10-21' \
    -H 'anthropic-beta: managed-agents-2026-04-01' \
    --aws-sigv4 "aws:amz:$AWS_REGION:aws-external-anthropic" \
    --user "$AWS_ACCESS_KEY_ID:$AWS_SECRET_ACCESS_KEY" \
    -H "x-amz-security-token: $AWS_SESSION_TOKEN" \
    -H "anthropic-workspace-id: $ANTHROPIC_AWS_WORKSPACE_ID"
```

**Google Cloud, Anthropic managed.** The host is `claude.googleapis.com`, the bearer token comes from `gcloud`, and both the project and the workspace ID sit in the URL path ahead of `/invoke`.

```bash
curl https://claude.googleapis.com/v1/projects/$ANTHROPIC_GOOGLE_CLOUD_PROJECT/locations/global/workspaces/$ANTHROPIC_GOOGLE_CLOUD_WORKSPACE_ID/invoke/v1/sessions/$SESSION_ID/threads/$THREAD_ID/stream \
    -H 'anthropic-version: 2026-10-21' \
    -H 'anthropic-beta: managed-agents-2026-04-01' \
    -H "Authorization: Bearer $(gcloud auth application-default print-access-token)"
```

When porting a script between these platforms, change the base URL, the authentication lines and the workspace placement, and keep `anthropic-version: 2026-10-21` and `anthropic-beta: managed-agents-2026-04-01` as they are.